**Three summaries, one check**

Rafael's code-migration agent works for so long that its history gets summarized three times in one run. He has a list of details that should survive, such as decisions about renamed modules, and isn't sure which summary to search.

These summaries come from compaction, the Claude API's `compact_20260112` context edit (beta flag `compact-2026-01-12`), which replaces the older conversation with a summary when context crosses a token trigger. When it fires several times, the last summary is the one to probe, because it covers the most history.

The Claude Cookbook (March 20, 2026) selects it this way in Python. `compaction_run.events` is the tutorial's own log of a run, not an API field:

```python
compaction_events = [e for e in compaction_run.events if e["kind"] == "compaction"]
if compaction_events:
    last_ev = compaction_events[-1]
    summary_text = last_ev["summary"]
```

Rafael then searches `summary_text` for each detail, rather than the end-of-run context, which may include later reads.